A support ticket reaches Kwame, the administrator at a design agency: a colleague's tablet no longer counts as a device that confirms her identity in Claude, and she doesn't recall removing it. He needs to know why it disappeared.

The Compliance API from Anthropic records a `trusted_device_revoked` activity whenever a trusted device, meaning one that can confirm the user's identity for sensitive actions, is removed from a user's account. He lists these from the activity feed:

```
GET /v1/compliance/activities?activity_types[]=trusted_device_revoked
```

The `reason` field says why the device trust was removed. It holds one of four values: `"org_member_removed"`, `"superseded"`, `"unspecified"` or `"user_revoked"`. Kwame finds the activity for her tablet, reads `reason`, and quotes that value in his reply to the ticket.